**Q: I'm new to Claude Code. I keep a folder of notes and drafts on my laptop, and I'd love for Claude to go through it on a schedule. Which feature should I be looking at?**

Look at Desktop scheduled tasks. These are Claude Code's local scheduled tasks: they run on your machine and have access to local files, which matches a job built around a folder on your own computer. Be careful not to confuse them with cloud scheduled tasks (formerly routines, in research preview), which have a similar name. A cloud scheduled task is a saved prompt, one or more repositories, and a set of connectors, and it runs in the cloud instead of on your laptop.